The signature check on an Access Transparency log checkpoint is part of verifying an organization's log, a beta feature read through the Compliance API. A checkpoint is the signed statement that commits to every entry so far. When one fails this check, treat the result as a verification failure. Report it to your Anthropic account representative or to Anthropic support at https://support.claude.com.